Users of a crossword-construction app mostly ask for quick synonyms, then occasionally ask Claude to repair a whole corner of the grid. The developer runs two separate conversations, one light and one heavy, and copies context between them.

Per-message `effort` keeps everything in one conversation. The app sets `effort` in a system message's `output_config` and sends the beta `mid-conversation-output-config-2026-07-01`. On the Claude API the supported models are Claude Fable 5.2, Mythos 5.2, Fable 5.1, Mythos 5.1, Opus 5, Opus 5.6, Sonnet 5.6, Opus 5.5, Sonnet 5.5 and Haiku 5.5, and other platforms may narrow that list.

Two of those models accept per-message `effort` only with thinking on. Claude Sonnet 5.5 returns a 400 when thinking is set to `between_tools`, and Claude Haiku 5.5 returns a 400 when thinking is `disabled`.